An on-call engineer, Dana, is chasing a report that clients of a weather-data MCP server stop hearing about updates after a network hiccup. She wants to see at a glance whether the update feed is still alive.

The stream-status badge in the MCP Inspector shows this on modern-era connections, meaning the 2026-07-28 revision of MCP. There a resource subscription is a long-lived stream rather than a session flag, so the header of the Subscriptions section carries a badge. After Dana clicks **Subscribe**, it moves from `Connecting...` to `Listening`. If the stream drops, it reads `Reconnecting...` while the Inspector re-sends `subscriptions/listen`. Once the stream closes for good, it reads `Stream ended`. Dana needs the server's Protocol Era to yield a modern connection, because the default is `legacy` and legacy subscriptions have no badge.